A vendor relations manager at a retail company finds that suppliers send questions at all hours. They ask about quality checks, whether their paperwork is in order, and which rules apply to their products. She wants an example of a retailer that handled this workload with AI.

Anthropic's article on retail AI transformation describes one. Lotte Homeshopping deployed an AI assistant to provide 24/7 support for its partner suppliers. The assistant performs three kinds of work: handling QA (quality assurance) inquiries, validating documentation, and guiding partners through regulatory requirements.

The people served in this case are suppliers, which matches the manager's problem closely. Anthropic includes Lotte Homeshopping among the organizations pulling ahead, which it says each started with a specific operational problem, proved value within weeks, and expanded from there.